**Worked example: exporting sessions from services in several languages**

A company runs back-end services in Go, Java, C#, PHP, and Ruby, and each needs to export every Claude Managed Agents session. Sessions come from the beta Sessions API at `GET /v1/sessions`.

A single response is not enough for this. Claude API list endpoints put one page of results in the `data` array, with at most `limit` items. Suppose there are 45 sessions, `limit` is 20, and pages come back full. The first response carries 20 items and a `next_page` cursor. Sending that opaque cursor in the `page` query parameter returns 20 more. The third response holds the last 5, and its `next_page` is `null`.

None of the services writes that loop by hand, since each Claude SDK has an iterator that follows `next_page`:

```go
client.Beta.Sessions.ListAutoPaging()
```

```java
client.beta().sessions().list().autoPager()
```

```csharp
(await client.Beta.Sessions.List()).Paginate()
```

```php
$client->beta->sessions->list()->pagingEachItem()
```

```ruby
client.beta.sessions.list.auto_paging_each
```

Forward-only iteration is all an export requires. A later admin screen adds a back button, and there the developers read `prev_page` from the sessions response and pass it as `page` themselves, because SDK auto-pagination does not reverse.

The screen also adds a sort toggle. On list endpoints that support sorting, `order` is `asc` or `desc`. A cursor obtained under `desc` is invalid under `asc`, so the toggle clears the stored cursor and requests the first page anew.